On her own desktop, an indie comic writer runs a cURL command that asks Claude to critique dialogue. The secret it sends was copied from her studio's old shared notes, and it turns out to be a legacy workspace key, linked to no person or service account. Her first thought is to create a new key to take its place.

For code that a developer runs on their own computer, Claude Platform's replacement is CLI sign-in. After she signs in with the `ant` CLI, her cURL request sends this header:

```http
Authorization: Bearer $(ant auth print-credentials --access-token)
```

A personal or service account key is the replacement only for the remaining code: code that isn't run on one's own computer and isn't a workload with an identity provider. A workload that has an identity provider moves to Workload Identity Federation instead.